Fewer errors and no more constant cross-referencing were the results once Brex engineers and designers had content guidelines built directly into their tools, Anthropic reported in October 2025. Getting there meant adding content-specific guidance from external best practices, accessibility standards and internal style guides to each component of the company's design system. Content designer Andy Reed estimated that doing this long-backlogged job by hand would have taken weeks if not months. He completed it in a few days using Claude Code, Anthropic's agentic coding solution.